**A weekly report on why jobs stalled**

An aquarium's operations lead wants a weekly table of how often the agent's feeding-log analysis paused, broken down by cause. The developer inspects the pause messages for a cause and finds none. The count also looks lower than what staff remember.

Both observations match how Claude Managed Agents (beta) reports on a workflow run, the background execution of a program the agent wrote to run many agents. The `workflow_run.status_idle` event says that the run paused and gives no reason. A pause at the session's budget sends it. A pause after an interrupt might send no event at all.

So the report can't fill a cause column from this event, and a tally of `workflow_run.status_idle` events can miss pauses that followed interrupts. An accurate heading for the figure is "reported pauses," with a note that interrupt pauses may be absent.